**Q: My plugin install in Claude Code stops with "Couldn't finish the checkout. Run with --debug." How do I find out what went wrong?**

The cause ends up in a debug log, so capture one and reproduce the failure. Start a Claude Code session that writes its debug log to a file, replacing `<path>` with the location you want:

```bash
claude --debug-file <path>
```

In that session, open `/plugin` and repeat the install or update that failed. Then read the debug log at the path you gave, where you look for the cause of the failed checkout. The same steps apply whether `Couldn't finish the checkout. Run with --debug.` appeared for a single plugin or for a marketplace.